**`anthropic-version` and `anthropic-beta` on Create Service Account (Claude API)**

`anthropic-version` and `anthropic-beta` are the two optional headers of the beta Create Service Account endpoint, `POST /v1/organizations/service_accounts`, which adds a named non-human workload identity to a Claude API organization. `anthropic-version` takes a string, and `anthropic-beta` takes an array of `AnthropicBeta` values. In curl, the version header looks like this:

```bash
-H 'anthropic-version: 2026-10-21'
```

Authentication is separate and is not optional: the call needs an OAuth access token with the `org:admin` scope.